Before his team installs any new add-on, Tomás, a platform administrator at a logistics company, writes down every outside address it connects to. A colleague has asked for a plugin that helps Claude build notifications, and Tomás needs to fill in that line of his inventory.

For the Knock plugin in the Claude plugin marketplace, the listing gives the answer under "What's included." The plugin contains an MCP connection named Knock, and that connection connects to `mcp.knock.app`. It is listed separately from the plugin's skills, such as knock-cli and knock-setup, which cover particular notification tasks. The plugin as a whole is described as "Skills and MCP tools for building notifications with Knock." Tomás records the name Knock and the address `mcp.knock.app` in his inventory.